**Exam question with model answer: caching across a 45-minute wait**

**Question.** An agent on the Claude API stops for 45 minutes between turns while a build finishes. A developer proposes keeping the 5-minute prompt cache warm: resend the unchanged prefix with `max_tokens: 0` every 4 minutes, timed from the previous request's start, as Anthropic did in its tests. Evaluate the proposal for Claude Fable 5.1 and Claude Fable 5.2.

**Model answer.** The technique works, but it was not the cheapest setting at this pause length. Per 5-issue triage session with 45-minute pauses, Anthropic measured:

- Claude Fable 5.2: 1-hour cache $0.53 USD, keep-alive $0.65 USD, plain 5-minute cache $1.43 USD.
- Claude Fable 5.1: 1-hour cache $0.59 USD, keep-alive $0.71 USD, plain 5-minute cache $1.68 USD.

The keep-alive numbers are also favorable ones, since sessions that lost keep-alive requests were left out. A lost request can let the cache expire, and both models' tests lost some.

On Claude Fable 5.2 the cause was timeouts. The test client allowed each request 30 seconds and did not retry. It gave up on 3 of 886 requests, all in the 45-minute schedule, and each time the next keep-alive request had to write the prefix again. Adding the two affected sessions back raises the mean to $0.73 USD, $0.20 USD over the 1-hour cache.

On Claude Fable 5.1 the cause was rate-limit refusals. On August 26, 2026, three sessions that sent each keep-alive request a single time lost requests this way and were excluded. The $0.71 USD figure is the mean of six other sessions, which resent a refused request within two seconds.

The recommendation is the 1-hour cache. Full marks require citing both the cost ranking and the excluded sessions.